"Claude in Microsoft Foundry: Building agents for production", an on-demand webinar on claude.com, lists model selection among the things it teaches. Viewers learn to pick the right Claude model by weighing three factors: their use case, their performance requirements, and their budget. The webinar also teaches how to deploy and authenticate models quickly, using Microsoft Foundry together with Microsoft Azure.